**Q: I'm new to the Claude Compliance API. When a teammate adds a file to a Claude project, what details will I get back about it?**

Uploads appear in the response of `GET /v1/compliance/activities` as `claude_project_file_uploaded` activities. Two identifiers come with each one: `claude_file_id` for the file, and `claude_project_id` for the project that received it, a tagged ID like "claude_proj_01HX...".

Three more fields describe the upload, and each may be missing or null:

- `filename`
- `purview_sensitivity_labels`, which takes one of the shapes Found, NotApplicable, Unreadable or NotChecked
- `inference_hooks_not_checked_reason`

Because `filename` isn't guaranteed, key your records on `claude_file_id` and treat the name as extra detail when it is present.